**Authenticating Claude Desktop on 3P to Azure AI Foundry**

To configure Entra ID details for Azure AI Foundry in Claude Desktop on 3P (third-party), set the tenant ID in `inferenceFoundryTenantId`, the client ID in `inferenceFoundryClientId` and the sign-in flow in `inferenceFoundryAuthFlow`. An Azure AI Foundry API key goes in a different setting, `inferenceFoundryApiKey`. All four belong to the Connection category. They differ on Admin Console support: the tenant ID, client ID and sign-in flow keys are marked as also working with the Admin Console, and the API key setting has no such mark.